**I assumed a 503 is a 503. Is there anything in the body worth reading when the Compliance API's Security posture endpoint returns one?**

Yes: `error.details.error_code` decides how you retry.

If it is `posture_evaluation_failed`, which arrives on a 503 `overloaded_error`, the result could not be produced. Wait for `retry-after` and then retry. Should the same error come back for one organization on later runs, contact Anthropic support once rather than after each occurrence.

If the 503 has no `error_code`, the failure is temporary, and exponential backoff is the right response. A 504 `timeout_error` gets that same treatment. To notice recurrence, log the `organization_id` and the error code for each failed run.